**Q: Same status, same type. Can one handler cover both cursor failures?**

The Claude Compliance API local session messages endpoint gives me 400 `invalid_request_error` in two cursor situations. I planned to restart from page one for both.

**A:** Give them separate branches, since the fixes differ:

```text
The page parameter is not a valid cursor for this request.
```

Here you resend the previous response's `next_page` value, unmodified, to the endpoint and session that issued it.

```text
The page cursor has expired. Restart the walk without a page parameter; results will reflect the current retention boundary.
```

Only this one calls for dropping `page` and beginning again. Status and type match, so the message text is what separates them. Messages might be reworded over time, so keep that comparison easy to update.